An omitted `thinking:` argument means one thing to Claude Opus 4.7 and Claude Opus 4.8 and another to Claude Opus 5. In the Anthropic PHP SDK that argument configures extended thinking. Without it, Opus 4.7 and Opus 4.8 do no thinking at all. Opus 5 has thinking on by default, so it treats the omission exactly as if `['type' => 'adaptive']` had been sent, and Claude decides when and how much to think. An unchanged request therefore behaves differently after the move to Opus 5.